**Where to state prerequisites and a review contact**

An author submitting an MCP server to the Claude Connectors Directory has to say what the connector is mainly for, which accounts, plans, or other setup users need first, and whether data is read, written, or both. Those answers belong in the developer portal's Use cases step. The person who should receive review updates is named, along with the company's name and website, in the step that follows, called Company.